Functional and business-process teams building their own fixes for problems they run into, and improving their everyday processes, is a use of agentic coding that Anthropic expects to grow steadily. Anthropic ranks that growth among the most significant trends it anticipates for 2026. The forecast is Trend 7, on the expansion of non-technical use cases, in the 2026 Agentic Coding Trends Report.